A game studio's playtest-feedback agent runs on Claude Managed Agents. A tools programmer is writing a raw HTTP script in three steps: reorganize the agent's memory, inspect the result, then start a new session with it. He has hard-coded a single opt-in header for the whole script.

The first step is a dream, a research preview job that turns a memory store and past transcripts into a new store. The opt-in values are beta headers, which unlock features before they enter the standard API, and this workflow needs a different one for each kind of call:

| Call | Beta header |
| --- | --- |
| Dream endpoints | `dreaming-2026-04-21` |
| Memory store calls | `agent-memory-2026-07-22` |
| Session calls | `managed-agents-2026-04-01` |

Creating and polling the dream takes the first row, reviewing the output store takes the second, and creating the session takes the third. The Claude SDK makes this choice automatically.